**Comparison: Records and Documents in Maven Bio**

The Maven Bio plugin for Claude holds two kinds of material, according to its marketplace listing: structured records and the source documents behind them. They serve different needs and are linked together.

| | Structured records | Source documents |
|---|---|---|
| Contents | Drug products, companies, clinical trials, indications, deals, financings, mechanisms, targets | FDA filings, SEC filings, clinical papers, press releases, conference abstracts |
| Form | Real-time structured life sciences data | Full text, structured sections or extracted citations |
| Use named in the listing | Deal benchmarking, among others | Evidence-based analysis |

**Records.** The listing says Maven Bio supplies Claude with real-time structured data, with each type of record connected to the others. Deal benchmarking draws on this side. The connector provides public-company financials, financing rounds and BD (business development) deals, and these are filterable by indication, so a comparison can be confined to one disease area.

**Documents.** Evidence-based analysis works with the texts themselves. Through the connector Claude can both search and read the five document types in the table. The three reading formats differ in scope: full text is the whole document, structured sections are its parts, and extracted citations are pulled out of it.

**How they connect.** The listing states that records are linked to each other and to the source documents behind them. A user who benchmarks deals in one indication can therefore move from the structured entries to the documents that support them.